**If I want Claude to write a script, run it, and then fix it, does that take several tools or several requests?**

One tool and one request can cover it. Adding the code execution tool to a Claude Messages API request automatically gives the model two capabilities. Bash commands let it run shell commands for system operations. File operations let it create, view, and edit files directly, which includes writing code.

A supported model such as `claude-opus-5-6` first evaluates whether code execution would help answer the question. If so, it may combine the two capabilities in any way within that single request: create the script, run it from Bash, view a file, edit the script, and run it again. The `code_execution_20250825` version supports both, and the two newer versions build on it.